The nda-review skill of Anthropic's commercial-legal plugin (claude-for-legal repository) has a fallback for teams without attorney-reviewed NDA positions. Claude does not route the non-disclosure agreement to signature on defaults. It treats YELLOW, the result that calls for a lawyer's eyes on specific items, as the right call, because YELLOW surfaces the NDA to a human who can decide. The user is offered two options: route the NDA for attorney review, or set the positions with their commercial counsel by running:

```
/commercial-legal:cold-start-interview --full
```